**How to start a first agent on Claude Managed Agents**

These steps follow the practice described by Jess Yan, product manager for Claude Managed Agents, Anthropic's APIs for building and deploying agents hosted in the cloud.

1. **Use the latest version of Claude Code.** Developers can build with Managed Agents through its built-in `claude-api` skill.

2. **Begin onboarding with a prompt.** To get started, give Claude this text:

```
start onboarding for managed agents in Claude API
```

3. **Describe the agent briefly.** Yan's own routine for a bespoke agent is to load the Managed Agents skill in Claude Code and outline a quick sketch of what she is looking for.

4. **Follow the build and steer it.** By her account, once the skill is invoked in Claude Code, the agent gets built with its integration steps explained along the way. Those explanations let her easily shift direction as needed.

5. **Let the session run.** Managed Agents sessions run in the cloud, so Yan can walk away and return to find the work done. She adds that processes which could never scale, because every launch has its own quirks, are now easy to automate with Managed Agents.

Yan directs this starting point at product managers in particular. To any who have not yet built an agent, she says that building one is where she would begin, and she writes: "The experiments and tools you've always wished existed are a single prompt and a few API calls away."